**Three ways the Eksplane plugin looks at a change**

The Eksplane plugin in the Claude marketplace has three components that examine changes to the Eksplane AWS/EKS platform. They differ in what they inspect and in whether they go on to apply anything. The comparison follows the plugin's listing.

| Component | Type | How it examines a change | Applies changes? |
|---|---|---|---|
| Eksplane MCP server | Server connecting to eksplane.xyz | Config checks and plan review | It is read-only |
| `review-plan` | Skill | Reviews a Terraform plan | Its review comes before the plan is applied |
| `deploy` | Skill | Previews with the deploy scripts | Applies non-production; production goes to the operator |

The MCP (Model Context Protocol) server does more than check and review. It also offers trial guidance, docs, example config and information on what is proven.

The `review-plan` skill concentrates on consequences. A Terraform plan sets out infrastructure changes that are pending, and the skill reports what an Eksplane plan destroys or replaces, why it does so, and what that means for workloads and data. One occasion for using it is when someone shares a terraform plan.

For `deploy`, the preview is the first stage of a longer job: applying Eksplane changes and shipping an application release. Once it has previewed, it applies the non-production changes itself and hands production to the operator. It then runs the image build in CodeBuild, the AWS build service, before the release.